**All I need is a simple pass/fail filter for user comments using Claude in Python. Which of Anthropic's sample functions fits, and what do I get back?**

Start from `moderate_message(message, unsafe_categories)` in Anthropic's content moderation guide, which takes the binary approach. Its prompt asks Claude (`claude-haiku-4-5-20251001` in the sample) for a JSON object with a Boolean `"violation"` field. When there is a violation, the object also lists the violated `"categories"` and gives an `"explanation"` of why the message is unsafe. After parsing that JSON into `assessment`, the function ends like this:

```python
contains_violation = assessment["violation"]
violated_categories = assessment.get("categories", []) if contains_violation else []
explanation = assessment.get("explanation") if contains_violation else None

return contains_violation, violated_categories, explanation
```

You always unpack three values. A clean message yields an empty list `[]` for the categories and `None` for the explanation.